**Briefing: the Deepcalc plugin in the Claude marketplace**

Deepcalc is a plugin listed in the Claude marketplace on claude.com, at `https://claude.com/marketplace/plugins/deepcalc`. Its maker is given as system operator, a name written in lower case, and the listing carries the label "Anthropic verified". The two attributions answer different questions: system operator made the plugin, while the verified label comes with Anthropic's name on it.

The listing describes the plugin in a single sentence: "Read, check and change spreadsheets in Deepcalc; every change waits on a branch for the person." The name Deepcalc therefore does double duty. It is the title of the plugin, and it is also the place where the spreadsheets are worked on.

Three activities appear in the first half of that sentence, namely reading spreadsheets, checking them and changing them. The second half attaches a condition to the last of the three. According to the listing, a change waits on a branch, and it waits there for the person. In general software usage, a branch is a separate line of work kept apart from the main copy. The word "every" sets the scope of the condition, so the listing's claim covers all changes and not a selected subset of them.